Checking SDK and API names against the documentation before release guards against names that have changed between versions. That advice comes from the preflight runbook for Zoom's Meeting SDK on iOS, a file in the partner-built Zoom plugin for Claude, which cautions that such names can drift by version. It points to two places for validation: the official docs, such as https://developers.zoom.us/docs/meeting-sdk/ios/, and the raw docs in the repo, such as `raw-docs/developers.zoom.us/docs/meeting-sdk/ios/`.